An exception thrown in streaming or middleware code tears down the response that the caller was receiving. An unfamiliar enum value, block type or field can trigger one, because the Claude API may return data that a particular SDK version has no model for. The remedy is to list the handled cases explicitly and let anything else pass through unchanged. This is the approach that CLAUDE.md asks of contributors to the Anthropic C# SDK, and it applies to all response handling, with streaming and middleware as the places where it matters most.